An online shop's order-lookup agent reaches its tool, and the developer now wants proof that strangers and oversized requests get turned away.

Workload authorization grants (beta) in self-hosted Claude Managed Agents trade a signed agent JWT for an OAuth token. After the tests with and without a vault, two sessions test refusal:

- One uses an agent unknown to the authorization server, with the same MCP entry and vault.
- One uses the allowed agent with a test vault whose credential adds only an existing scope that the agent can't have.

Search the servers' logs for both session IDs. Each must show a `cause` of `grant_refused`. The `answer` must be `invalid_grant` for the unknown agent and `invalid_scope` for the extra scope. Otherwise, the scope test passes only if the administrator confirms that its token was issued without that scope.